**`${VAR}` and `${file:/path}`: secret expansion in `gateway.yaml`**

`${VAR}` and `${file:/path}` are the two reference forms that keep secrets out of the Claude apps gateway's `gateway.yaml`. The first points to an environment variable and the second to a file, and the gateway resolves both at boot. Secrets such as `client_secret`, `jwt_secret` or `postgres_url` should use one of these forms and not be written directly in the file.

```yaml
oidc:
  client_secret: ${OIDC_CLIENT_SECRET}
```